The lbo-model skill, in the model-builder plugin of Anthropic's financial-services GitHub repository, specifies the shape of sensitivity tables in an LBO (Leveraged Buyout) model. Grids must have odd dimensions, 5×5 or 7×7, so that a true center cell exists. Row and column axis values are symmetric around the base case:

`[base-2Δ, base-Δ, base, base+Δ, base+2Δ]`

The center cell's output must equal the model's actual IRR/MOIC, which confirms the table is wired correctly. That cell is highlighted with medium-blue fill `#BDD7EE` and bold font.